**Compliance API additions of October 8, 2026**

The Compliance API gained two beta capabilities on October 8, 2026. Its chat endpoints now also return chats from the unified Claude experience. That addition is for Claude Enterprise organizations and works with the existing Compliance Access Key. Separately, the Compliance API can download Claude Docs documents, delivering them as Word files.